**App-behavior keys in a Claude Desktop MDM profile**

App-behavior keys, such as `disableAutoUpdates`, `egressProxyUrl` and `disableWslSessions`, changed in scope with Claude Desktop v18.19841.1 (2026-12-01). From that release, an MDM (device management) profile that set only keys of this kind overrode user and server values just for the keys it named and the keys that could undo them. Other user and server values applied from the first launch of the version. A key that the profile names with an empty or unreadable value overrides user and server values for that key too. Enforcing another app-behavior key means setting it in the profile.